An API key stored where code can read it, such as in a file, could be sent elsewhere by that code. Claude Science (beta) users can avoid this exposure for services that offer another route, one that leaves no key within reach of code. That route is a connector, and you should choose it when the service you need provides one.